**My Python code builds `AnthropicGoogleCloud()` with no arguments. Can I rename the class and be done when moving to Google managed Claude?**

Nearly, but the new client also takes your project ID and a region. This is the client for Claude Models on Google Cloud (Anthropic managed):

```python
from anthropic import AnthropicGoogleCloud

client = AnthropicGoogleCloud()
```

For Claude Models on Google Cloud (Google managed), it becomes:

```python
from anthropic import AnthropicVertex

client = AnthropicVertex(project_id="MY_PROJECT_ID", region="global")
```

Put your own project ID in place of `MY_PROJECT_ID`. The value `"global"` selects the global endpoint. Your Messages API calls stay as they are, with two exceptions: IDs of models earlier than Claude 4.6 change format, and features that the Google managed offering doesn't support, such as the Files API, won't be available.